Delete Bundle Domain is a beta method of the Claude API that removes one Claude Tag Bundle Domain. It uses the HTTP `DELETE` verb on a path under the organization's Claude Tag bundles, with one placeholder for the Bundle's identifier and one for the Bundle Domain's identifier:

```
DELETE /v1/organizations/claude_tag/bundles/{bundle_id}/domains/{domain_id}
```

The caller fills in `bundle_id` and `domain_id` to name exactly which Bundle Domain is removed.